Templates in Saga — Project Tracker for AI Agents are reusable sets of tasks that support variable substitution. Saga, a Jira-like project tracker plugin in the Claude marketplace, lists four tools for managing them: `template_create`, `template_list`, `template_apply` and `template_delete`. An AI agent works with Saga's templates by calling these tools.